Claude in Claude.ai takes over the most tedious part of status reporting, which is sifting through various tools and messages to find updates and decisions. Working from a user's connected tools, it queries multiple data sources at once, extracts information from different formats and creates an organized report. Work that takes hours when done manually is reduced to minutes.